A computer science student has an Anthropic account and a free evening. He wants the shortest route from his laptop's terminal to seeing Claude control a desktop.

For the Anthropic Computer Use Demo in the anthropics/claude-quickstarts repository, the Claude API route takes two commands. He finds his API key in the Claude Console, exports it as `ANTHROPIC_API_KEY`, and starts the container:

```bash
export ANTHROPIC_API_KEY=%your_api_key%
docker run \
    -e ANTHROPIC_API_KEY=$ANTHROPIC_API_KEY \
    -v $HOME/.anthropic:/home/computeruse/.anthropic \
    -p 5900:5900 \
    -p 8501:8501 \
    -p 6080:6080 \
    -p 8080:8080 \
    -it ghcr.io/anthropics/anthropic-quickstarts:computer-use-demo-latest
```

The `-e` flag hands the key to the container, the `-v` mount keeps settings between runs, and the four port mappings expose the demo's access points. Once the container is running, he opens http://localhost:8080 in his browser to see the agent chat and the desktop together.